# Compatibility Sheet: Claude Managed Agents Session Operations

This sheet lists where session operations run, which models they support and how session data is kept. A session operation is any call that retrieves, lists, updates, archives or deletes an existing session.

**Release status.** The feature is beta, and its header is `managed-agents-2026-04-01`.

**Platforms.** All four offer it in beta:

- Claude API
- Amazon Bedrock
- Claude Platform on AWS
- Claude Models on Google Cloud (Anthropic managed)

**Models, grouped by family.**

| Family | Model IDs |
| --- | --- |
| Fable | `claude-fable-5-2`, `claude-fable-5-1`, `claude-fable-5` |
| Mythos | `claude-mythos-5-2`, `claude-mythos-5-1`, `claude-mythos-5`, `claude-mythos-preview` |
| Opus | `claude-opus-5-6`, `claude-opus-5-5`, `claude-opus-5`, `claude-opus-4-8`, `claude-opus-4-7`, `claude-opus-4-6`, `claude-opus-4-5-20251101` |
| Sonnet | `claude-sonnet-5-6`, `claude-sonnet-5-5`, `claude-sonnet-5`, `claude-sonnet-4-6` |
| Haiku | `claude-haiku-5-5`, `claude-haiku-4-5-20251001` |

**Model configuration.** Once a session exists, its model configuration is locked, and that includes the agent's `inference_geo` pin. There are two moments at which the pin can be decided. The first is when the agent is saved. The second is when a session is created, where a `model` override (`Model` in the C# and Go SDKs) can set or clear the pin for that one session.

**Data retention.** Sessions are stateful resources, and a transcript remains until you delete it. Managed Agents is not eligible for ZDR (zero data retention). The single exception is self-hosted Managed Agents under Legacy ZDR.